**How does Claude Code's analytics decide that a commit was "assisted"? I'm worried the numbers will be inflated.**

The contribution data is calculated by matching Claude Code session activity with GitHub commits and pull requests (PRs). On the inflation worry, Anthropic says it calculates this conservatively: only code where it has high confidence in Claude Code's involvement is counted as assisted. Code that doesn't reach that level of confidence is left out of the assisted count. This matching is the basis of contribution metrics, the feature Anthropic introduced in public beta on January 29, 2026 to report PRs merged and lines of code committed with and without Claude Code assistance.